**Prohibited elements in applying-brand-guidelines**

The `applying-brand-guidelines` example skill in Anthropic's claude-cookbooks repository keeps a "Never use" list as part of its quality standards. It rules out clip art or stock photos without approval; Comic Sans, Papyrus or decorative fonts; rainbow colors or gradients; animations or transitions unless they are specified; and competitor branding or references. The list is written for the skill's fictional sample brand, Acme Corporation.